**`/loop` tasks and an SSH host's time limit**

A `/loop` task that comes due can start a turn (Claude's work until it finishes responding) in an idle Claude Code engine during a Claude Desktop SSH remote session. A turn that the engine starts by itself neither pauses nor restarts the count toward the host's unattended time limit, which Linux hosts can set for Claude Desktop 6.6395.0 or later. If the turn is still running when the limit arrives, it ends with the engine.